**AgentMail connector: what areas does it cover?**

Six. The AgentMail connector for Claude, which gives AI agents their own email inboxes, exposes these groups of capabilities over MCP: inboxes, messages, threads, search, drafts and attachments. The inbox group manages the agent's inboxes themselves, and the message group handles individual emails. Threads are full conversations, and search is full-text across both threads and messages. Drafts can be written, edited and sent, with scheduling available. The attachment group retrieves files by ID and extracts text from PDF and DOCX files. An agent reaches each group through the connector's tool calls.